`--limit` in the `ant` CLI means different things depending on the Admin API list. For Claude Enterprise member and invite lists it sets the total number of results, and for group and role lists it sets the page size. The SDK's `limit` is a page size, because iterating makes the SDK fetch more pages automatically. This Python loop does not stop at 20 members:

```python
import anthropic

client = anthropic.Anthropic()
for user in client.organization.users.list(limit=20):
    print(user.email)
```